**Got `failed` on an outcome. Did the agent simply run out of attempts?** I was about to raise `max_iterations` on my Claude Managed Agents session.

Exhausting the iterations has its own result, `max_iterations_reached`. In Managed Agents (beta), `failed` on `span.outcome_evaluation_end` means the rubric, the criteria the grader scores against, does not apply to the deliverables. A description and rubric that contradict each other are one cause. Suppose the description asks for a slide deck while the rubric requires all figures in a single .xlsx file.

After `failed`, the session transitions to `idle` instead of starting another revision. Compare the `description` and `rubric` you sent in `user.define_outcome`, make them agree, and send a new `user.define_outcome` event.